Tomás manages rental properties through a platform that serves many landlords. Its setup notes say that each request must identify which customer account it belongs to, in addition to the normal login. He has finished the sign-in part of Claude's form and can't see where this second value goes.

On his Pro plan, Tomás is adding a custom connector, a link from Claude to the platform's remote MCP (Model Context Protocol) server. When a server needs other headers, such as a tenant ID, they go in through "Add extra header," found under Other options. He clicks it, adds the header that the platform asks for, and then clicks "Add" to finish. The same control is available on Max, and to those who add connectors for Team and Enterprise organizations.